The Enterprise Admin API key is the credential for looking up and changing Slack channel settings with the Claude Tag API, which is in beta for Claude Enterprise organizations only. Put the key in `ANTHROPIC_API_KEY`, then create the Python SDK client with no arguments and make the request:

```python
client = anthropic.Anthropic()

page = client.beta.organization.claude_tag.slack_channels.list(
    slack_workspace_id="T01ABCD2EFG",
    slack_channel_id="C05HJKL6MNP",
)
```